**How does the Managed Agents dispatcher know that the pod asking for work is a real sandbox? We run the upstream Agent Sandbox controller.**

A container called `fetch` handles that. In self-hosted sandboxes for Claude Managed Agents, every sandbox pod has a `fetch` container that proves the pod's identity to the `cma-dispatcher` pod and receives the work secret, which embeds a short-lived session token.

On the upstream Agent Sandbox controller, the sandbox is taken from a warm pool, and `fetch` presents a Kubernetes service-account token scoped to the dispatcher. The GKE add-on works differently: its admission policy bans every kubelet-issued credential in a sandbox pod, so there the proof is a nonce, a random value made for that sandbox alone.